**Is there a one-shot script to verify a whole MCP tunnel release, provenance included?**

Yes. With cosign 3 or later, this loop checks the Helm chart and both images of a Claude Enterprise MCP tunnel by digest:

```bash
(
  set -- \
    --certificate-identity-regexp '^https://github\.com/anthropics/(mcp-gateway|tunnel)/\.github/workflows/publish\.yml@refs/heads/main$' \
    --certificate-oidc-issuer https://token.actions.githubusercontent.com
  for REF in \
    us-docker.pkg.dev/anthropic-public-registry/charts/tunnel@<chart-digest> \
    us-docker.pkg.dev/anthropic-public-registry/images/tunnel-gateway@<gateway-digest> \
    us-docker.pkg.dev/anthropic-public-registry/images/tunnel-client@<client-digest>
  do
    cosign verify "$@" "$REF" > /dev/null &&
      cosign verify-attestation --type slsaprovenance1 "$@" "$REF" > /dev/null &&
      echo "Verified $REF" || exit 1
  done
)
```

`cosign verify` checks the signature and `cosign verify-attestation --type slsaprovenance1` checks the provenance, both with the same identity and issuer arguments. Fill in the digests from the MCP tunnel releases page, and deploy only if three `Verified` lines print.